Sheet-music software has tiny symbols, so a developer's Claude agent requests magnified views of a passage before clicking a note. He is about to write math that converts the next click from the magnified picture back to the whole screen, and he also plans to send raw captures from a very large monitor.

Both plans need adjusting for the computer toolset (`computer_toolset_20260801`), the current form of computer use on the Claude API. Coordinates in its calls are in the pixel space of the full screenshots that his application returns. This holds after a `zoom` call as well, so a following `left_click` refers to the full screenshot and needs no conversion from the magnified view.

Those screenshots must already fit the model's image limits. If he scales a capture down to fit, the coordinates refer to the scaled screenshot that he returned.